An architecture firm's internal tool answers questions about building specifications, and staff consult the same PDFs week after week. The developer wants to stop encoding each file into every call and needs to know which hosting options leave him free to choose how a file is supplied.

Three platforms list no source-type restriction for PDF support: the Claude API, Claude Platform on AWS, and Claude Models on Google Cloud (Anthropic managed). A source type is the way a PDF reaches Claude, such as base64 data in the request or a `file_id` that references a Files API upload. On all three, PDF support is available for all models through both the Messages API and Managed Agents.

The names matter, because similar-sounding platforms differ. Amazon Bedrock and Claude Models on Google Cloud (Google managed) accept base64 sources only.